Kwame is planning a Linux desktop client for a music school's remote lessons. A friend who built a similar C# program on Windows needed a translation layer to reach Zoom's library, and Kwame asks whether his windowed C++ program will need one too.

In the Linux Qt architecture of the Zoom plugin's SDK wrappers guide (`anthropics/knowledge-work-plugins`), there are only two layers. The top one is a Qt application written in C++, built with Qt Widgets or QML, which uses Qt's signals and slots for event handling. The bottom one is the native Zoom SDK library, `libvideosdk.so`, which handles video and audio processing and network communication.

The two are joined by direct C++ calls. The native Zoom SDKs are themselves written in C++, so the Qt application integrates natively, whereas the guide's Windows C# design places a C++/CLI wrapper between the app and the SDK.